**Q: My understanding is that the k12-teacher-skills evals aren't push-button, and I'll have to wire up the LLM judging myself. Have I got that right?**

You have. To use the rubrics in the GitHub repository anthropics/k12-teacher-skills with an LLM as judge (a language model that grades the output), you need to do some manual setup, or you can feed the rubrics into an existing eval harness that you already run. The evals README describes two steps. First, start with a set of lesson materials; the repository's skills can generate a new set. Second, pass those materials and the associated rubric CSVs to an LLM along with a judge prompt that instructs it to score the materials `0` or `1` against each rubric criterion. The README also supplies a sample system prompt for the judge.